ClickHouse, a Claude Code plugin in the Claude plugin marketplace, connects Claude to a user's ClickHouse Cloud databases. Through that connection, according to its listing, the user can browse four kinds of things: organizations, services, databases and table schemas. The browsing happens through natural conversation, so the user asks Claude about them in ordinary language.